A data analyst listed her dashboards repository in her channel's @Claude settings so that it would be present in every new session. The next session had the dashboards code, but the shared utilities repo that the workspace had always supplied was no longer cloned.

The config-guide skill of the claude-tag-troubleshoot plugin, in Anthropic's claude-tag-plugins repository, explains the cause. The setting she changed is default source repos on an agent scope, which determines which GitHub repos are auto-cloned into new sessions. Settings inherit from organization to workspace to channel, and this one resolves as first-non-empty along that chain. An agent scope that sets any value replaces its parent's list entirely, while one left empty inherits the parent's list. To have both repos cloned, her channel's list has to name both. Clearing the channel's list would bring back the workspace's list instead.